The `web_fetch` entry of the agent toolset in Claude Managed Agents (beta) restricts the hosts the fetch tool reaches through `allowed_domains` or `blocked_domains`. Domains in either of those lists must be written without a path. An entry such as `example.com` fits the rule, while `example.com/docs` breaks it because `/docs` is a path. This restriction is one of the ways Managed Agents differs from the Messages API, which uses the same two field names.